**Troubleshooting after updating to Claude Code 2.1.280**

*My saved effort level is not applied on Opus 5.5.*
If the level was saved before `/effort` became per-model, Claude Code 2.1.280 no longer applies it to newly released models such as Opus 5.5. The model begins at its default effort until you pick a level, so choose one with `/effort`.

*Opus 4.7, Opus 4.8 or Fable 5 is no longer at its launch-default effort.*
Version 2.1.280 stopped these three models from holding that default over your configuration. Look for `/effort` used in `-p` or the Agent SDK, an `effortLevel` from a project, managed or `--settings` source, or a per-model level. The launch default no longer overrides any of them.

*My `PermissionRequest` hook shows an error.*
Check the hook's type. Agent-type hooks do not run on that event as of 2.1.280, because their answer could never allow or deny the request. The error directs you to command or http hooks.

*A plugin marketplace stopped loading, or cannot be added.*
Compare its name with the reserved marketplace names. A name that imitates a reserved one is refused at the moment of adding, and a marketplace with such a name that was already added no longer loads.

*`ctrl+l` or `cmd+k` no longer clears the transcript view in fullscreen mode.*
Clearing was introduced in 2.1.260 and reverted in 2.1.280. Both keys are back to redrawing the screen.